A regional hotel group is sketching an agent that adjusts room rates. One engineer assumes that letting the agent query the booking system's private MCP server forces the team to run the agent's scripts on its own machines too. Another believes the opposite: hosting the scripts will automatically settle how that server gets reached. Both are merging two decisions that Claude Managed Agents (beta) keeps apart.

A self-hosted sandbox determines where the agent's code runs. It moves tool execution onto infrastructure you control while Anthropic keeps running the agent. An MCP tunnel determines how Anthropic reaches MCP servers in your network. Neither depends on the other. The hotel team can keep execution in Anthropic's cloud sandboxes and add only a tunnel to the booking server. It can also self-host execution with no tunnel at all, or adopt both.